Two reads of a just-canceled dream may show different token totals. In Claude Managed Agents, a dream is an asynchronous memory curation job in research preview, and in-flight work can continue for a few seconds after the cancel request has changed the status. A first read might therefore not hold the true total. The way to get the final figure is to retrieve the dream by ID repeatedly and stop when the numbers no longer move. Those numbers are in the dream's `usage` fields.